`VideoSDKQtDemo` is the CMake project for the Linux Qt example in the partner-built Zoom plugin, which shows a desktop app built on the Zoom Video SDK. It requires CMake 3.14 or later and compiles as C++17. Qt is located with `find_package` for the Core and Widgets components, using Qt6 or the equivalent Qt5 call, and ALSA is a required package for audio.

```cmake
cmake_minimum_required(VERSION 3.14)
project(VideoSDKQtDemo)

set(CMAKE_CXX_STANDARD 17)

find_package(Qt6 COMPONENTS Core Widgets REQUIRED)
# Or: find_package(Qt5 COMPONENTS Core Widgets REQUIRED)

find_package(ALSA REQUIRED)
```